**I'd like to hand out five-minute tokens to agents from Claude Managed Agents. Won't they lose access to my MCP server unless I include a refresh token?**

Leave the refresh token out, because renewal works differently here. With workload authorization grants (beta, available by request), Anthropic renews access by signing a new grant, a short-lived JWT that identifies the agent and its organization. Your authorization server verifies that grant and issues another access token.

Your part is to state the token's lifetime. Always put `expires_in` in the response so that Anthropic can renew the token before it expires. For five minutes, the response looks like this:

```json
{
  "access_token": "eyJhbGciOiJSUzI1NiIs...",
  "token_type": "Bearer",
  "expires_in": 300,
  "scope": "tickets:read"
}
```